The Eval-Driven Agent Development workshop, in Anthropic's cwc-workshops repository, lists four requirements. Node.js must be version 22 or higher, and the `ant` CLI must be version 1.6.0 or higher. Docker can be any recent version, supplied by Docker Desktop or OrbStack. The last item is an Anthropic API key from https://platform.claude.com/settings/keys. These commands check the install:

```bash
node --version    # should be v22.x or higher
ant --version
docker ps         # should not error
```